**Client state after `tasks/cancel` in the MCP Tasks Extension**

`tasks/cancel` frees a Model Context Protocol (MCP) client from tracking a task any further. Under the Tasks Extension (SEP-2663, created 2026-04-27), the client MAY delete all state associated with the task as soon as it sends the cancellation. One example is the list of `inputRequests` keys it has already answered, where `inputRequests` holds the server-to-client requests that a task needs fulfilled before it can proceed. The client also does not need to poll `tasks/get` again to wait for the `cancelled` state.